`regenerate_signing_secret` is a method of `client.beta().organization().webhooks()`, the beta resource for organization webhook endpoints in the Anthropic Rust SDK. It regenerates the signing secret of one webhook endpoint. The method takes `WebhookRegenerateSigningSecretParams` and sends `POST /v1/organizations/webhooks/{webhook_endpoint_id}/regenerate_signing_secret`. Awaiting the call returns a value of type `BetaOrganizationWebhookEndpointSigningSecret`.

```rust
// params: WebhookRegenerateSigningSecretParams
client
    .beta()
    .organization()
    .webhooks()
    .regenerate_signing_secret(params)
    .await
// returns BetaOrganizationWebhookEndpointSigningSecret
```